**Q: My output token spend on the Claude API is higher than I'd like. What can I really control?**

Claude decides when to stop generating, so managing output tokens mostly means handing the model tighter constraints. Three controls matter, and each does a different job.

To shorten the visible response, specify the exact output shape in the prompt, ideally with an example. To reduce tokens spent on reasoning, such as thinking blocks and exploratory tool calls, adjust effort. The `max_tokens` parameter is a hard ceiling on a single response, but the model never sees it, and a response that reaches it is simply cut off. Treat `max_tokens` as a backstop for runaway jobs and shape everyday output with the prompt and effort.